**Q: If I attest a second time to the same Security posture control, does my earlier note survive?**

It may or may not. When a new attestation saves, it replaces the stored fields, such as the value, the time, and the attesting account. The earlier comment, which is the written answer saved with the attestation, is kept, replaced, or deleted. These effects don't apply if the save is refused. The Security posture page in claude.ai usually refuses when the control has a hidden comment, meaning one saved before data-handling settings that block comments applied. The refusal protects that comment, but it isn't guaranteed, and a save that goes through can delete it. Contact your Anthropic account team first if you might need a hidden comment.